**Artifact apps owned by another of a user's organizations**

An installed Claude artifact app (beta) that is owned by another of a user's organizations can't get app permissions, such as notifications or keyboard shortcuts, or full access to the computer. It can get them only after the user selects that organization in Claude and installs the app again. One exception applies: app permissions that were allowed earlier can stay until the app's next version.